Kenji is wiring up a chat box for an open-source dashboard. His agent run has been created and has an ID, but nothing happens, because he hasn't yet passed along what the visitor typed. In Claude Managed Agents, a user turn reaches a session as an event of type `user.message`. The Python SDK sends it with `client.beta.sessions.events.send`, which takes the session's ID and a list of events:

```python
from anthropic import Anthropic

client = Anthropic()
client.beta.sessions.events.send(
    session_id=session.id,
    events=[
        {
            "type": "user.message",
            "content": [
                {
                    "type": "text",
                    "text": "List the three most recently updated repos in the anthropics org.",
                }
            ],
        }
    ],
)
```

Here `session` is the object returned earlier by `client.beta.sessions.create`. The message's `content` is a list of blocks and not a bare string, so the visitor's words go into the `text` field of a block whose `type` is `"text"`.